Two developers at a robotics firm have different troubles. Ingrid writes in a language that has no library for the team's contract tests, and Jamal looks after a shared workspace full of failing checks and abandoned branches. The Swagger Contract Testing plugin in the Claude marketplace has an agent for each. For Ingrid, pact-implementor builds a new Pact client library from scratch in any language, and it is meant for languages that don't have a Pact implementation yet. For Jamal, pact-maintainer is the Pact ecosystem maintenance agent. It is invoked to audit the health of a PactFlow workspace, fix failing verifications, clean up stale branches or old versions, or update consumer tests.